**Tracing three requests through a busy day of Claude Code analytics**

Imagine an organization whose Claude Code usage on 8 September 2025 produced 2,450 records. Here is how a client would retrieve them from the Claude Code Analytics API, an Admin API endpoint on the Claude API at `/v1/organizations/usage_report/claude_code`.

The page size decides how many round trips are needed. Leaving out `limit` yields 20 records per page, which would take 123 requests. Setting `limit` to its ceiling of 1000 brings that down to three.

*Request 1* carries the only mandatory parameter, `starting_at`, plus the optional `limit`:

```bash
curl "https://api.anthropic.com/v1/organizations/usage_report/claude_code?\
starting_at=2025-09-08&\
limit=1000" \
  -H "anthropic-version: 2026-10-21" \
  -H "x-api-key: $ANTHROPIC_ADMIN_KEY"
```

`starting_at` names a single UTC day, written YYYY-MM-DD. Nothing from 9 September onward is returned, even though the name sounds like the start of a range.

*Request 2* happens because the first response has `has_more` set to `true`. The client copies the `next_page` string, unmodified, into the third parameter, `page`. That string is an opaque cursor, for instance `page=page_MjAyNS0wNS0xNFQwMDowMDowMFo=`.

*Request 3* repeats the step with the newer cursor and collects the last 450 records. Its `has_more` is `false`, which tells the client to stop.

Suppose new usage data arrives between requests 2 and 3. The cursor encodes where the last record sat, and the whole pagination session works against one consistent data boundary, so the client neither loses a record nor receives one twice. This cursor design exists for organizations with many users.

Organizations on Claude Platform on AWS cannot use this API and view Claude Code usage on the **Usage** page in the Claude Console instead.